`error.details.error_code` is the field to look for in the response body when the Admin API refuses a request for customer-owned storage, a feature of the Enterprise Frontier Safeguards (EFS) beta. The `ant` CLI prints the whole response body on a refusal. With Anthropic SDKs such as Python, TypeScript and C#, the call fails with an error whose text holds the whole body.